**Q: We've finished the statistics part of our draft. Which part of the NIH/FDA template in the anthropics/healthcare clinical-trial-protocol skill covers ethics and oversight?**

That material comes next, in Section 10, Supporting Documentation and Operational Considerations. Its subsection 10.1, Regulatory, Ethical, and Study Oversight Considerations, describes the regulatory and ethical considerations and the context for the conduct of the trial. No text is entered directly under the headings for 10 or 10.1; the content goes under the subheadings below them, such as 10.1.1, Informed Consent Process. The guiding ethical principles that the study follows sit elsewhere, in the Statement of Compliance at the beginning of the protocol.